Samuel is writing a parser for a nightly job that records where each federation rule is enabled in his Anthropic organization. He first needs the top-level shape of the JSON that comes back.

The Claude API's beta List Federation Rule Workspaces endpoint, `GET /v1/organizations/federation_rules/{federation_rule_id}/workspaces`, returns an object with two fields. `data` is an array of `BetaFederationRuleWorkspace` objects describing the rule's explicit per-workspace enablements. `next_page` is typed as a string or null and is defined as an opaque cursor for the next page, but this endpoint always sets it to `null` because everything arrives in a single response.

Samuel's parser therefore iterates over `data` and never follows `next_page`. The job authenticates with an OAuth access token that has the `org:admin` scope, as the endpoint does not accept Admin API keys.